While reviewing a client's Claude Managed Agents, a freelance consultant named Dele checks where the links that an agent may open are allowed to come from. For one agent the value comes back null, and he is unsure whether that means no links or any link.

Null is the permissive case. In the Anthropic Terraform provider's `anthropic_beta_agents` data source (provider address `anthropics/anthropic`, public beta), the `web_fetch` tool config has a read-only attribute at this path:

```
items.tools.agent_toolset_20260401.configs.web_fetch.url_sources
```

`url_sources` states which sources contribute URLs that the tool may fetch, always in the object form. It is null when not set, and a null value allows every source. Dele therefore records that this agent's `url_sources` was never set and excludes no source. When the object is present, he reads its three nested attributes: `client_tool_results`, `server_tool_results` and `user_input`.